**Platform memo: what stays the same wherever Managed Agents event deltas run**

A team that chooses where to host a Claude Managed Agents application may ask whether live previews depend on that choice. Event deltas are the feature behind those previews: they deliver response text in increments while the model is still generating it, ahead of the complete `agent.message` event.

*Availability.* The feature is part of the Managed Agents API and is in beta on every model. Its status is identical on four platforms:

- Claude API
- Amazon Bedrock
- Claude Platform on AWS
- Claude Models on Google Cloud (Anthropic managed)

Neither the platform nor the model moves event deltas out of beta.

*Required header.* Beta headers give access to features before they join the standard API. Requests that use event deltas send `managed-agents-2026-04-01`. The session thread endpoints are gated behind the beta, so a request with no managed-agents beta header finds no endpoint there and receives a 404 on the stream URL.

*Zero data retention (ZDR).* The endpoints `/v1/agents`, `/v1/sessions` and `/v1/environments` are not eligible. One exception exists: self-hosted Managed Agents under Legacy ZDR. A session is a stateful resource, and its transcript persists until you delete it.

*HIPAA.* Managed Agents is not eligible, and this applies to all of its sub-features, event deltas among them. The same three endpoints fall under this status. The exception for self-hosted Managed Agents under Legacy ZDR is stated for ZDR only.